Pressing Stop did not always keep Claude stopped after the 2.1.337 release of Claude Code, since one of its fixes could cause Claude to begin working again. That fix was meant for cloud sessions at a usage limit, where requests were being refused repeatedly. Because of the side effect, it was taken back out in Claude Code 2.1.339.